`client.files.delete(fileId)` is how the Claude API TypeScript SDK ends a file's stay in the Files API. Its argument is the ID string of the file to remove. Without this call, a stored file persists until its optional expiry, if one was set at upload. SDK 0.119.0 or later is required and no beta header is used. The Files API is unavailable on Amazon Bedrock and Google Vertex AI.

```typescript
import Anthropic from "@anthropic-ai/sdk";

const client = new Anthropic();
await client.files.delete("file_011CNha8iCJcU1wXNR6q4V8w");
```